**Is Assemble Pro one of Anthropic's own plugins? I saw it with a verification label in the Claude marketplace and assumed Anthropic built it.**

Anthropic did not build it. The Claude marketplace listing for the Assemble Pro plugin names its maker as Assemble Pro, so the plugin and its maker share a name. The label you saw reads "Anthropic verified", and it appears on the listing alongside a separate line crediting the maker.

As for its purpose, the Assemble Pro plugin is for construction takeoff and estimating. Takeoff means measuring quantities from construction drawings, and estimating means pricing the job. You can find it listed among the marketplace's plugins at claude.com/marketplace/plugins/assemble-pro.